**Who a federated workload becomes, where it can act and for how long**

When a token matches a workload identity federation rule, the rule decides the identity, the workspace, the scope and the lifetime of the access. In `client.beta.organization.federation.rules.create()` (Claude Admin API, Python), these answers go in `target`, `workspace_id`, `oauth_scope` and `token_lifetime_seconds`. One trap remains: naming a workspace in the rule is insufficient unless the service account is also in that workspace, since token exchange needs it there. An `org:admin` OAuth token is required to create the rule.

```python
# keyword arguments passed to federation.rules.create, besides name, issuer_id and match
access = dict(
    target={"type": "service_account", "service_account_id": sa.id},
    workspace_id="wrkspc_...",
    oauth_scope="workspace:developer",
    token_lifetime_seconds=600,
)
```